**Sending the same manual with every question**

A field service app lets technicians ask Claude about a large equipment manual. The backend attaches the entire file to each request, uploading identical content again and again. Technicians also ask for generated spreadsheets, and the developer has no tidy way to retrieve them.

The Files API on Claude Platform handles both directions. You upload a file once and then refer to it by `file_id` in later requests. The backend can store the manual's `file_id` beside the equipment record and use that reference for each new question.

For output, the Files API lets you download files that skills or the code execution tool create. When Claude builds a parts spreadsheet through either of those, the app downloads the file and hands it to the technician.